**We want our MCP server's interactive UI to work in Claude and in other AI clients too. Do we have to maintain a fork for each one?**

No fork is needed. An MCP App, meaning interactive UI that your MCP server renders in a conversation, can run from one codebase in Claude and in other hosts that support MCP Apps. The condition is that the other host supports MCP Apps.

One value does differ between hosts: `ui.domain`, the field that names the sandbox origin your app is served from. Each host defines its own format for it. Claude's format is the first 32 hex characters of the SHA-256 of your server URL followed by `.claudemcpcontent.com`, and another host will have a format of its own.